**Q: What comes first in the document that /pre-meeting produces in the Claude for Financial Advisors plugin?**

Two unnumbered sections open the prep doc: the Executive Summary and the Data Note. The Executive Summary is a short read for the advisor before walking into the meeting, and the Data Note gives the provenance for everything below it. The numbered sections, beginning with Client Snapshot, come after these two. The pairing is shared within the plugin, because the drift analysis from its /portfolio-rebalance-review skill opens with the same Executive Summary and Data Note.